**What can Claude Cowork do before I install any plugins?**

Claude Cowork has four abilities out of the box. It can read your files, run code in a sandbox, browse the web, and connect to a growing list of apps through MCP connectors, which are the integrations that link Claude to outside tools. None of that requires a plugin. A plugin in Claude Cowork adds a layer on top of those basics: an installable package of skills, subagents, and connectors built around one specific job.